Tracking attendance in a Zoom meeting is tied to the `meeting.participant_joined` webhook event, while logging a departure time is tied to `meeting.participant_left`. Updating status and notifying users follows from `meeting.started`. Finalizing records and triggering post-processing waits for `meeting.ended`. This event-to-action mapping comes from the runtime phase of the meeting-details-with-events guide, which belongs to the partner-built Zoom plugin for Claude in the anthropics/knowledge-work-plugins GitHub repository.